A team lead at a design agency has blocked one of Anthropic's skills because the agency has its own version of that workflow. He wonders whether the block holds when the skill arrives by another route, through the desktop app, or when it appears under a different label.

Claude Code's deny rules were widened to cover both cases in version 2.1.283 (September 25, 2026). A deny rule is a permission rule that blocks what it matches. The two forms are:

```
Skill(anthropic-skills:<name>)
Skill(skill:<name>)
```

The first form was changed to also block that skill when Claude Desktop delivers it as a plugin. Denies of the second form were changed to match the skill's alias and display name. He keeps his existing deny rule and makes sure the team runs 2.1.283 or later.